**Is there one authoritative table for what caching and batching actually cost on Claude? I keep finding single numbers quoted without a model attached.**

Yes: the Pricing page in the Claude Platform docs, https://platform.claude.com/docs/en/about-claude/pricing. It is the full price list, and it includes batch discounts and prompt caching rates.

Be wary of figures quoted without a model name, because the price of a cache read differs by model. On Claude Fable 5, for instance, a cache read costs $1 per million tokens, a 5-minute cache write $12.50 and a 1-hour cache write $20. Cache reads there are 10% of the base input price, whereas Claude Fable 5.2 charges 2.5% and Claude Opus 5.6 charges 5%. Batch API requests are 50% off input and output on Claude Fable 5.